**Standalone Claude Design versus design artifacts**

Design work in a Claude organization is covered by two separate true/false settings in the Compliance API's Get effective organization settings response. If the design is an artifact, the relevant name is `artifact_type_design_enabled`, labeled "Design" under "Artifact types". If the question is about members reaching their projects in the standalone Claude Design product, admins use "Enable for your organization" for Claude Design, and the API name is `claude_design_enabled`.